**Workflow-defined agents: what model, what tools?**

*And do my tool permissions still apply to them?*

They do. In a Claude Managed Agents (beta) dynamic workflow, the session's agent writes the workflow, and that workflow can define its own worker agents. Such a worker takes its system prompt from the workflow and runs on the same model as the session agent. It also receives the session agent's `tools`, `mcp_servers` and skills, and its tools keep their permission policies.

One caution applies to the inheritance: today a workflow-defined agent gets all of those tools, MCP servers and skills, but the API doesn't promise that it will get the full set. Treat that completeness as current behavior.